**Claude Code Base Action: development setup**

Claude Code Base Action, the GitHub Action that runs Claude Code within GitHub Actions workflows, is set up for development in three steps. A contributor forks the repository on GitHub and clones the fork, installs dependencies with Bun, and exports an Anthropic API key as an environment variable:

```bash
git clone https://github.com/your-username/claude-code-base-action.git
cd claude-code-base-action
bun install
export ANTHROPIC_API_KEY="your-api-key-here"
```

The values `your-username` and `your-api-key-here` are placeholders for the contributor's own GitHub username and key.